An oncologist's trial measures how long patients go before their disease progresses. He asks whether the enrollment figure in his protocol will come from a formal calculation.

Time to progression, like survival, is a time-to-event endpoint. The clinical-trial-protocol skill in Anthropic's life-sciences repository notes in Step 4 that its sample size calculator, `scripts/sample_size_calculator.py`, may not support time-to-event endpoints. The commands it shows for the script use `--type continuous` or `--type binary`.

When the primary endpoint is time-to-event, the skill tells Claude to use a pattern-based approach drawn from similar trials found in the skill's Phase 1, and to add a disclaimer. The oncologist should therefore expect a figure that rests on comparable trials, accompanied by that disclaimer.